One edit covers the local data writes of the Claude for Healthcare plugin, including those made by subagents and Workflow workers, because both inherit the user's setting. The plugin's skills and bundled MCP servers store files beneath `~/.claude/data/healthcare`, and the user lists that directory once in `~/.claude/settings.json`. The key that takes it, as stated in `plugins/healthcare/CLAUDE.md` in anthropics/healthcare, is `sandbox.filesystem.allowWrite`.